While your company waits to hear back from Anthropic, start preparing for the program requirements if you intend to accept the terms, as meeting them can take time. The result is sent by email. Applicants on Claude Models on Google Cloud (Anthropic managed) or Claude Platform on AWS should also check the Verification Portal, because delivery to them isn't assured. Both habits belong to the review period of the Enterprise Frontier Safeguards application, a beta program.